**When I choose audit samples by judgment, what kinds of items does the finance plugin's audit-support skill tell me to look for?**

For targeted (judgmental) selection, the audit-support skill in Anthropic's finance plugin has you identify items with specific risk characteristics. It lists six: high dollar amounts above a defined threshold, unusual or non-standard transactions, period-end transactions that carry cut-off risk, related-party transactions, manual or override transactions, and transactions with new vendors or customers. You then select the items matching those risk criteria and document the rationale for each targeted selection. The skill warns that the resulting sample is not statistically representative.